Tobias has just inherited a museum's exhibition project from a colleague who left. Somewhere in his Creative Cloud files is the poster artwork, there is a long planning document he has not read, and the files need sorting.

For this mix of chores, Adobe for Claude has a capability that its Claude marketplace listing calls searching, organizing, and summarizing content. Adobe for Claude is the plugin that brings Adobe capabilities into a Claude conversation, and the listing says it can find Creative Cloud assets, summarize documents, and manage files directly from that conversation. Each of those three actions answers one of Tobias's chores. He can ask in the chat for the poster artwork to be found among his Creative Cloud assets, then ask for a summary of the planning document, and then describe how he wants the files managed.